**Blocking a claude.ai connector's tools in local and SSH sessions**

An administrator may want to stop Claude Code from using the tools of a particular claude.ai connector in the Code tab of Claude Desktop. When those sessions run locally on the user's computer, or on a remote host over SSH, the block is set through the organization's connector tool controls.